Slack, Google Drive and other services connected to Claude process data on infrastructure that belongs to them, and that infrastructure may sit outside the United States. This remains true for a usage-based Claude Enterprise organization that has US-only inference turned on. The setting reaches only inference, meaning the processing done by Claude's models to generate a response, so connectors and third-party services fall outside it.